**`tags[0]` as the stratification key**

`tags[0]`, the first tag on an eval case, is the key used to stratify the train/test split when a Claude-powered app is iteratively improved against an eval. Cases are drawn at random and stratified by that tag. Baseline score plays no part in the draw. Filling train with low scorers would show the analyzer, which reads train transcripts to propose changes, nothing but pathological cases, so it would tune for the tail. Such cases also regress toward the mean when re-run.